Three editors at a publishing house want to pass a draft skill among themselves in Claude. It isn't ready for the whole company, so they ask Ingrid, an owner of their Claude organization, whether it has to be listed for everyone first.

It doesn't. Skill sharing lets people share skills and plugins with specific colleagues without publishing them to the directory, which is Claude's unified place for finding skills, connectors, and plugins. It is separate from the Publishing setting, found in Organization settings > Plugins & skills in the "Policy" tab, which decides whether people can publish to the directory.

A skill shared directly goes straight to the recipient's skills list and doesn't appear in the directory. A directly shared plugin is listed under "Shared with you" in Customize > Plugins.